A design agency with forty staff signs up for a copywriting platform. The platform's developer wants one approval to cover the whole agency, and she needs a way to say which customer that approval concerns.

Three parameters of the pushed authorization request (PAR) in Claude Platform OAuth (beta) express this, shown here without the rest of the body:

```json
{
  "connection_type": "organization_shared",
  "connection_auth_target": "platform",
  "user_profile_id": "AGENCY_USER_PROFILE_ID"
}
```

With `connection_type` set to `organization_shared`, an administrator approves the connection for an entire organization. Setting `connection_auth_target` to `platform` routes the connection's requests to the owner of the OAuth app, here the copywriting company. The `user_profile_id` identifies a user profile that represents the agency. That profile lives in the developer's own organization and must not be archived.